**Worked example: finding out why a chaos experiment failed**

Suppose an engineer has connected Claude to Steadybit, a chaos engineering platform, using the Steadybit connector from the Claude marketplace. The connector operates on the engineer's own Steadybit tenant, where Claude can explore what is running, design and execute experiments, and interpret their results. This example concerns interpreting results.

A run of an experiment, called an execution, has failed. The engineer types: "Why did this experiment fail?"

Several kinds of evidence are within Claude's reach:

- **The steps.** Past executions can be reviewed step by step. The connector's execution tools include `get_execution`, `get_execution_report` and `get_execution_artifact`.
- **The logs.** Claude can read execution logs, and the tool list has `get_execution_log`.
- **The metrics.** Measurements recorded during the run can be queried. The metric tools are `list_execution_metrics`, `get_execution_metric` and `list_metric_label_values`.
- **The analysis.** The connector also has `analyze_execution`. Its listing says that a user who asks why an experiment failed gets "an analysis grounded in the actual run data, not guesswork."

The engineer then widens the question to the service as a whole. Claude can pull reliability advice and service risk reports, and the matching tool names are `get_reliability_advice` and `get_service_risk_report`. The connector's other discovery tools are `get_service`, `get_target`, `get_target_stats`, `get_action`, `list_environments` and `list_teams`.

Had the engineer wanted to stop a run instead of studying a finished one, Claude can cancel runs through the connector, whose execution tools also include `cancel_execution`.